`AllStreaming()` is the iterator that belongs to the streaming form of the Go SDK's tool runner, a beta feature that automates tool use loops on the Claude API. It pairs with a runner created by `NewToolRunnerStreaming()`. The non-streaming runner has similarly named pieces: it is created with `NewToolRunner` and its messages are iterated with `All()`.